**I keep mixing these up in the Anthropic Python SDK: do `proxy` and `base_url` both go on the same object?**

They go on different objects, though a single constructor call covers both. `base_url`, the address of the server that receives your requests, is an argument of `Anthropic`. `proxy` is an argument of `DefaultHttpxClient`, the SDK's HTTP client class, and you hand that object to `Anthropic` as `http_client`:

```python
from anthropic import Anthropic, DefaultHttpxClient

client = Anthropic(
    base_url="http://my.test.server.example.com:8083",
    http_client=DefaultHttpxClient(proxy="http://my.test.proxy.example.com"),
)
```

Stick with `DefaultHttpxClient` here instead of a raw `httpx2.Client`, since it keeps the SDK's default timeouts and connection limits. Never substitute a client from the `httpx` package.